**Sidecar file plus markdown reference**

A sidecar file stores an image or other binary payload outside the trace text of an eval run on a Claude-powered app. The trace keeps a markdown reference where the payload appeared in the turn:

```
![](<path from flow root>)
```

Non-image payloads get a link instead. The report then shows a thumbnail, and the analyzer subagent that proposes changes can open the real file. Raw base64 or blobs bloat the trace and render as noise. Reserve a bare placeholder like `<[binary: 12kB]>` for payloads not worth keeping.